**Payment options and limits for Major's linked billing**

Major's linked billing (beta) is an arrangement in which a customer links a Claude Platform organization that Anthropic bills directly, and Anthropic then bills for Claude usage in Major. The customer has two ways to pay for that usage: an existing Anthropic commitment, or pay as you go. Major's Claude Marketplace listing notes two limits. Some credits can't be used, and any subscription that Major charges is billed separately.